**AWS access portal session duration and Claude Desktop on 3P**

**AWS access portal session duration** is an IAM Identity Center setting that controls how long people stay signed in to Claude Desktop on 3P when it uses AWS sign-in for Claude Platform on AWS. AWS sign-in means each person authenticates through the organization's IAM Identity Center. On devices that receive an exported configuration deployed with MDM (mobile device management), people click **Sign in with AWS** the first time they open the app.